**Q: Experienced dev here, writing TypeScript handlers for actions in the email-agent demo (anthropics/claude-agent-sdk-demos). Any guidance on repeated execution and on what failures should say?**

The demo's v2 actions design gives a recommendation on each point. A handler is the async function that an action template exports, and it runs when a user clicks the action's button in chat.

First, design handlers to be idempotent when possible, meaning that running the same action again has no further effect beyond the first run. The advice is qualified with "when possible", so it is a goal and not an absolute requirement.

Second, provide error messages that are clear and actionable. The missing-template error is a good model: it names the template that wasn't found and lists the available template IDs.